**Am I right that I can put together an agent in ClickHouse Cloud without programming, and then let my teammates use it?**

You are right on both counts. ClickHouse Cloud, whose built-in ClickHouse Agents feature is powered by Claude, lets you build agents without code. Three ingredients go into one: you write instructions, you add skills, and you connect tools with MCP, the protocol used to link tools to the agent. Once the agent exists, you can share it with your team. That sharing takes place under your ClickHouse Cloud permissions, as the product's Claude Marketplace listing states.